**Q: How do I add a new teammate to our Anthropic organization from a script instead of by hand?**

Use the Create Invite endpoint of the Claude API, `POST /v1/organizations/invites`. It invites a user to join the organization by email. You send the person's address and the role they should have, and the response is an `OrganizationInvite` object describing the invite. The endpoint accepts an `anthropic-version` header, which is optional.

```bash
curl https://api.anthropic.com/v1/organizations/invites \
    -H 'Content-Type: application/json' \
    -H 'anthropic-version: 2026-10-21' \
    -H "Authorization: Bearer $ANTHROPIC_API_KEY" \
    -d '{
          "email": "user@example.com",
          "role": "user"
        }'
```

The roles that you can request depend on whether you have a Console or API organization or a Claude Enterprise organization. The `user` role shown here is accepted by both kinds.